**My environment has no zoom. Does the computer use toolset require it?**

*I'm moving a computer use agent to Claude Haiku 5.5 with `computer_toolset_20260801`. We never built a zoom action. Do I have to opt in to it, or can I ignore it?*

Zoom is opt-out. The `computer_toolset_20260801` toolset, through which Claude Haiku 5.5 supports computer use, has zoom enabled by default. You don't have to build it, but an environment that doesn't implement zoom should switch it off by adding this setting:

```json
"configs": { "zoom": { "enabled": false } }
```

If your environment does implement zoom, you can leave this setting out, since the default already has it on.